**I'm hand-building URLs for `GET /v1/organizations/analytics/usage` with no SDK. Do I comma-separate model names, and will the API complain if a teammate mistypes one?**

Use brackets and repetition. In a query string for Claude's Usage and Cost Analytics API (beta), a list filter's name ends in `[]`, and you write the filter again for each value:

```text
models[]=claude-opus-5-6&models[]=claude-sonnet-5
```

The API won't catch a typo for you. A misspelled model name returns no error and matches nothing, so in a two-model filter the usage of the mistyped model would quietly drop out of your report. Compare the names against the `model` values you see when grouping by `model`. Direct HTTP calls also need the `anthropic-beta: analytics-usage-cost-2026-08-24` and `anthropic-version` headers.